**Two things called "server" in the course's MCP architecture**

Reading or updating a document in the CLI chatbot from Claude Academy's "Claude with Amazon Bedrock" course is done by tools belonging to the Model Context Protocol (MCP) server. This MCP server is distinct from the application's own server. Communication with it runs both ways, and the component at the other end of that link, held inside the application's server, is the MCP client.